A firmware developer, Jonas, has written his own review procedure for embedded code. His fingers already type `/code-review` out of habit, and he wants that same command to run his procedure in place of the one that ships with Claude Code.

The built-in `/code-review` is a bundled skill: its instructions live inside Claude Code, with no `SKILL.md` file to edit. It can be replaced, though. Jonas writes a skill of his own and names it exactly `code-review`. It can be either a project skill or a personal skill. A skill with that name replaces `/code-review`.

If all he needed were a few extra project rules for reviews to follow, he could add them to a `REVIEW.md` file and leave the built-in command in place.